Anthropic's network of Claude Compliance API integration partners takes applications from security, compliance or IT platforms. The invitation is addressed to platforms that have built a Compliance API integration. The Claude Compliance API is the interface that gives enterprise security and compliance teams programmatic access to conversation content and activity events from Claude.